# Briefing: Keeping Baseline Evals Away From Production

The Baseline step in Anthropic's single-agent-loop-kit skill scores a multi-agent system before its design changes. Several of its rules keep that scoring separate from real systems and real customer data.

Claude writes no task and no runner until it has asked the person, in a single message, for a safe way to run a test request and for real requests to draw on. The first means the entry point plus test accounts, a sandbox or stand-ins for anything touching real customer data, such as refunds, emails, tickets and lookups. If the repo already has these, Claude names them and asks whether they are safe to use. The second means ten to twenty transcripts, tickets or logged requests, or the most common requests per subagent when none can be shared. Claude then ends its turn and waits. `PLAN.md` keeps the entry point, what makes it safe and who said so, for a later session.

The kit rates real transcripts as the best source of tasks and replayable production events as the best source of realistic state. Each request is rewritten onto test accounts and records first: real names, order numbers and addresses do not go into task files or traces, and a sandbox would not contain them anyway.

A new runner gets one run with no model in the loop. Every stand-in for a write is called directly and checked to confirm nothing real changed, ahead of the small probe run that precedes the baseline.

Work stops if the system cannot run a test request outside production, or if nobody can say what a correct outcome is for common requests. Claude says so plainly, puts the blocker at the top of `PLAN.md`, leaves the audit as a reading of the code, and makes no change.